**jq one-liner for the decline trail?**

*Debugging a Claude Fable 5.2 call made with curl and the beta `fallbacks` option. I need each model change on its own line.*

The Messages API records switch points as blocks of type `fallback` in the `content` array. Each has `from.model` and `to.model`. With the response body in `$response`:

```bash
echo "$response" | jq -r '.content[] | select(.type == "fallback") | "\(.from.model) declined; \(.to.model) continued"'
```

You get one line for every model that ran and declined on this turn. Empty output does not prove that `claude-fable-5-2` answered, though. Sticky turns carry no `fallback` block even when the fallback model serves them, so this filter prints nothing there. To detect those, look for a `fallback_message` entry in `usage.iterations`.